**Q: I prototyped a chatbot against the Claude API, and now my company wants it on Microsoft Foundry. Does the Messages API drop to some lesser tier over there?**

It keeps the same status. On Microsoft Foundry, the Claude Messages API is Available for all models, exactly as it is listed for the Claude API, Anthropic's own platform. It is marked stable on both. Foundry is one of seven supported platforms, next to the Claude API, three AWS offerings (Amazon Bedrock, Amazon Bedrock (bedrock-runtime), and Claude Platform on AWS), and the Anthropic managed and Google managed variants of Claude Models on Google Cloud. Anthropic lists no model as excluded from the Messages API on Foundry.